**Cloning Claude Code plugins from GitHub with no SSH key**

An environment without a GitHub SSH key needs a route other than SSH for fetching plugin sources hosted on GitHub. Starting with version 2.1.141, released May 13, 2026, Claude Code could do that clone over HTTPS. The switch was an environment variable called `CLAUDE_CODE_PLUGIN_PREFER_HTTPS`.